The **Claude's connectors** tab is the first place to look when Claude Tag, which is Claude working in Slack channels on Team and Enterprise plans, leaves a connected tool out of its list of what a channel can reach. The tab sits under **Claude's access** at `claude.ai/admin-settings/claude-tag`. If the tool doesn't appear on the tab, connect it again. If it does appear, open the tool's page and confirm that it applies to the channel in which the question was asked.